**We want the advisor off in Claude Code, but a bunch of our scripts pass `--advisor`. Will they all start erroring?**

They won't. Set `CLAUDE_CODE_DISABLE_ADVISOR_TOOL` to `1` to disable Claude Code's advisor tool. The `--advisor` flag is still accepted afterward; it simply has no effect, so existing scripts that pass it continue to run without errors and need no edits.

```json
{
  "env": {
    "CLAUDE_CODE_DISABLE_ADVISOR_TOOL": "1"
  }
}
```

Two other things change once it's set. The `/advisor` command becomes unavailable, and Claude Code ignores any configured `advisorModel`, so you don't have to remove that value for the advisor to stay off.